**Remote Microsoft 365 connector in Claude Desktop: does its traffic touch Anthropic?**

Yes. Anthropic hosts the remote Microsoft 365 connector. If your organization manages Claude Desktop with the Enterprise Admin Console and configures that connector, its tool inputs and outputs pass through Anthropic's infrastructure.

This follows from the general rule for tools: tool calls go to whichever connectors you configure, and this particular one runs at Anthropic. Prompts and model responses follow their own path to your inference provider, so count the connector as a separate data path when you map out where your data travels.